**Q: Our team has its own way of building front-end code, and honestly most of it lives in people's heads. Does the Figma plugin for Claude Code have anything for writing those conventions down as rules?**

It does. The command for this in the Figma plugin for Claude Code is `/create-design-system-rules`, which generates custom guidelines that encode your team's development conventions.

```
/create-design-system-rules
```

The plugin's listing in the Claude plugin marketplace also includes a related example prompt in plain language, written for a React codebase:

```
Create design system rules for my React project
```

The output of this command is a set of guidelines. Turning Figma frames into code is the job of a separate command in the same plugin, `/implement-design`.